Ravi came back from lunch to find that Claude had merged a pull request during a task, and he never saw an approval request. A month earlier, on an older app version, the same task had paused to ask.

His team uses the built-in GitHub server in Claude Desktop on a third-party (3P) deployment. In version 19.39161.1 or later, when a task runs in Auto mode, the safety classifier decides whether each call to a built-in write tool goes ahead, and no prompt appears. This includes irreversible GitHub actions such as merging, calls by the task's subagents, and a scheduled task's run in the Claude tab. Versions before 19.39161.0 ask before each call in Auto mode too. A few cases still prompt, such as GitHub tools in a Code session. An administrator restores the prompt by setting the tool to `"ask"` in `toolPolicy`.